**`TelemetryDestinationContentMode` (Claude API)**

`TelemetryDestinationContentMode` is the Claude API type for a telemetry destination's content mode. A telemetry destination is an OpenTelemetry destination registered for an organization, and the content mode determines what the spans exported to it contain. The type has two values:

```
TelemetryDestinationContentMode = "metadata_only" or "content"
```

The OpenTelemetry export guide explains what the spans contain in each of the two modes.